A team lead at an engineering consultancy swapped the company's default Sonnet model for a newer Sonnet. A week later, two analysts were still on Opus, and a colleague in Frankfurt was still on a European model ID. He filed it as a bug.

This is intended behavior in Claude Desktop on third-party (3P) 20.12914.0 or later. Putting a new model first in `inferenceModels` replaces users' earlier choices once, but with exceptions. When the old and new defaults belong to one family, as two Sonnet models do, people who chose an Opus or Haiku model stay on it. People who chose a model in a different region or on a different gateway route also stay put: someone on an `eu.anthropic.` model is not moved when a `global.anthropic.` model takes over as default. These users can switch in the model picker themselves.